Every Friday, a volunteer coordinator at a food bank copies sign-ups from one spreadsheet into another by hand. One evening he types to Claude, "how do I automate this?"

That phrasing matches a skill in the KitScout plugin on the Claude Marketplace. The skill is called `before-you-build`, and its description says to use it before writing code, when the user asks to build or automate something new. It names an app, program, bot, script, pipeline or integration as the kinds of thing covered, and it gives sample openings such as "make a program that..." and "how do I automate...".

The timing follows from what KitScout's listing says about the plugin as a whole: before a user builds something new, it researches first and weighs every route, including not building at all. The coordinator's request falls at that point, with no code yet written.